At a game studio, a Claude agent refactors gameplay scripts, and its eval awards points when the conversation log contains a sensible plan and a tidy wrap-up. Scores are high, yet some refactors break the build.

Grading a transcript for "did it say the right things" is the weakest signal available for an agent. The main score should come from a programmatic check of the end state, meaning code that inspects the workspace after the run for passing tests and a clean diff.

The transcript keeps one narrow job, which is process guardrails: whether the agent asked before deleting something, or whether it leaked a secret. A model judge also has a limited role. It is reserved for taste dimensions that an end-state check cannot see, such as the readability of the refactored script, the minimality of the change, and the quality of the PR description.